**Q: Syllabus for "Claude on Google Cloud"? How many parts?**

The Claude Academy course "Claude on Google Cloud" has eight sections, listed in this order:

1. Accessing Claude with the API
2. Prompt evaluation
3. Prompt engineering techniques
4. Tool use with Claude
5. Retrieval Augmented Generation
6. Features of Claude
7. Model Context Protocol
8. Agents and workflows

"Accessing Claude with the API" is the place to start for fundamentals. Prompting gets two separate sections, one for evaluation and one for engineering techniques. The list ends with "Agents and workflows", which deals with architecture patterns for autonomous AI systems.